**Messages API general availability in the Anthropic Python SDK**

The Messages API became generally available in the Anthropic Python SDK in version 0.16.0, released on 2024-02-13. That release also allowed a message response to be passed in request params. The messages endpoint had first been added to the SDK, with streaming helpers, in version 0.8.0 on 2023-12-19.